Lucía manages the laptop fleet at an education technology company. Another team has finished deploying a central server for Claude Code, and her job is to make every developer machine use it for login.

That server is the Claude apps gateway, the self-hosted control plane Anthropic introduced on June 29, 2026 for Amazon Bedrock and Google Cloud. Anthropic's rollout step takes place on client machines. Lucía configures two parameters in the file `managed-settings.json`:

- `forceLoginMethod`
- `forceLoginGatewayUrl`

With those parameters configured, clients connect to the company's gateway on first boot. From there the gateway-aware `/login` flow applies: developers authenticate against the company's identity provider, and the client applies the managed settings defined on the server automatically at sign-in. Later changes to allowed models and default settings can be made centrally.